**Which files belong to my Managed Agents session? Need the PHP call.**

Use the beta files client and scope the listing to the session. In the Claude PHP SDK the method is `$client->beta->files->list()`, called with two named arguments. `scopeID` holds the session ID, and `betas` is an array that carries the Managed Agents beta, `managed-agents-2026-04-01`.

```php
$files = $client->beta->files->list(
    scopeID: 'sesn_abc123',
    betas: ['managed-agents-2026-04-01'],
);
```

Replace `sesn_abc123` with the ID of your own session. The argument is named `scopeID`, not `sessionID`, even though its value is a session ID. The listed files are in `$files->data`, so `$files->data[0]->id` is the ID of the first one.